TLS 1.3 is the version of the Transport Layer Security protocol that Anthropic said, on December 18, 2026, the Claude API will require in the future. It was also the recommended fix for any client or proxy that uses TLS 1.2 without P-384. That setup needed immediate attention because the TLS certificates for the Claude API, Claude Console, and claude.ai were changing to P-384 keys. Enabling P-384 was the other accepted option.